Glean Assistant is the part of Glean, a context platform for enterprise AI listed in the Claude Marketplace, that helps employees with questions and decisions. The listing says it works with Claude models and brings together information from connected systems. With that information, employees can find answers and make informed decisions based on company knowledge.